Stuck on a flagged exchange from a pharmacology study aid, a developer asks the company's Anthropic contact to "just read the conversation and say what's wrong with it". The contact can't.

Enterprise Frontier Safeguards (beta) requires Anthropic Human Review to be off. When that setting is on, a small, specialized team at Anthropic can review what automated safety monitoring finds, and it can stay on only for a workspace on Anthropic-managed storage. With it off, a finding can become a Safety Case that your own team reviews.

The people at Anthropic who handle a Safety Case then see limited details, such as its ID, its category, and any proposed action. Your Transcripts, the records of the flagged messages, are unreadable to them. The developer has to investigate using the Transcripts and the company's own logs.